An architect at a ski-rental chain is sketching how a new booking assistant will connect to the Claude API. His diagram has a box labeled "secret string goes here," and he assumes that the box is mandatory for any integration.

It may not be. A Developer API key, the secret that lets code call Claude, is one way to authenticate, but Claude Platform also has authentication methods that don't use a key. The Authentication page of the Claude Platform docs has a "Choose your path" guide for selecting such a method, and he can consult it before creating anything.

If he settles on a key after all, he creates it in the Claude Console on the API keys page with **Create key**, as long as his role allows it, and sets it in the `ANTHROPIC_API_KEY` environment variable.